# Worked example: the life of a telemetry destination in the Anthropic Go SDK

An administrator's Go program manages one telemetry destination for an organization from creation to removal. It uses `client.Beta.Organization.TelemetryDestinations`, a beta resource of the Anthropic Go SDK. In the code, `destinationID` is a string holding the ID of the destination, and error checks are left out for brevity.

```go
// newParams:    anthropic.BetaOrganizationTelemetryDestinationNewParams
// testBody:     anthropic.BetaOrganizationTelemetryDestinationTestParams
// updateParams: anthropic.BetaOrganizationTelemetryDestinationUpdateParams
// query:        anthropic.BetaOrganizationTelemetryDestinationGetParams
// deleteBody:   anthropic.BetaOrganizationTelemetryDestinationDeleteParams
created, err := client.Beta.Organization.TelemetryDestinations.New(ctx, newParams)
result, err := client.Beta.Organization.TelemetryDestinations.Test(ctx, destinationID, testBody)
updated, err := client.Beta.Organization.TelemetryDestinations.Update(ctx, destinationID, updateParams)
fetched, err := client.Beta.Organization.TelemetryDestinations.Get(ctx, destinationID, query)
deleted, err := client.Beta.Organization.TelemetryDestinations.Delete(ctx, destinationID, deleteBody)
```

`New` sends POST /v1/organizations/telemetry_destinations, and `created` is an `*anthropic.BetaTelemetryDestination`. It is the only call above that needs no destination ID.

The program then tests the destination. `Test` posts to /v1/organizations/telemetry_destinations/{destination_id}/test, and `result` has its own type, `*anthropic.BetaTelemetryDestinationTestResponse`.

A later change goes through `Update`, which posts to /v1/organizations/telemetry_destinations/{destination_id}. Reading the destination back with `Get` uses GET on that same path. Both `updated` and `fetched` are `*anthropic.BetaTelemetryDestination` values.

Removal is a DELETE to /v1/organizations/telemetry_destinations/{destination_id}, and `deleted` is an `*anthropic.BetaDeletedTelemetryDestination`.

When the program needs the collection instead of one destination, it calls `TelemetryDestinations.List` with `anthropic.BetaOrganizationTelemetryDestinationListParams`. That method sends GET /v1/organizations/telemetry_destinations and returns `*pagination.PageCursor[anthropic.BetaTelemetryDestination]`.